Kwame maintains an open-source mapping library. He would like every contributor's coding assistant to skip past approval requests instead of halting, and he wonders whether he can commit that preference to the project so it applies to anyone who clones it.

For Claude Code, he can't. The relevant setting is `permissions.denyInsteadOfPrompting`, which, when true, denies a tool call that would have waited for approval and lets the turn go on. It can be set in two places: a user sets it in their own user settings, or an organization sets it in managed settings. A repository cannot set it on a user's behalf.

Kwame can set it to true in his own user settings. Each contributor who wants the behavior does the same, unless their organization has set it in managed settings.